The Gmail inbox traps guide in Anthropic's Small Business plugin tells skills to apply two filters before counting anything as inbound human mail. Storefront and processor senders are removed first. Bulk and transactional senders follow, such as `no-reply`, `noreply`, `notifications@`, `store+`, `learn@` and `ads-`. If nothing survives both filters, the skill reports zero plainly. A raw thread count is never to be presented as inquiry volume.